Written deliverable length refers to the size of files that Claude Opus 5 writes to disk, including reports, Markdown documents and summaries. These are often longer than on prior models. The issue is separate from conversational verbosity, which concerns how long chat replies run. A product that includes Claude-authored documents should add explicit calibration for Claude Opus 5:

```text
Match the length of written documents to what the task needs: cover the substance, but do not pad with filler sections, redundant summaries, or boilerplate.
```